**I'm new to this. When I report a Claude user to Anthropic for copying my work, is it enough to just name the work?**

No, naming the work alone leaves the claim incomplete. Your written copyright infringement claim to Anthropic needs two separate descriptions: one of the copyrighted work that you allege has been infringed, and another of where on the platform the allegedly infringing material is located. You also have to say how to reach you, with contact information such as your address, telephone number and e-mail address. Beyond those, the claim still needs a signature, a good-faith belief statement, and a statement of accuracy and authority made under penalty of perjury.